Ravi schedules a nightly script that runs Claude Code in SDK mode to triage failing tests. He has two worries: a run could cost more than he intends, and the process could sit idle after the work is done. His current fix for the second is a separate job that kills leftover processes each morning.

Claude Code has a built-in control for each. Version 2.0.28 (October 27, 2025) added the `--max-budget-usd` flag for the SDK, which Ravi passes to give the run a maximum budget in US dollars. Version 2.0.35 (November 6, 2025) added the `CLAUDE_CODE_EXIT_AFTER_STOP_DELAY` environment variable, which automatically exits SDK mode after a specified idle duration and is useful for automated workflows and scripts. Setting that variable in the job's environment replaces his cleanup job. He needs 2.0.35 or later to use both together.